**`content_scan` on the Plugin object**

`content_scan` is an object on the Plugin that the Plugins API's Create Plugin endpoint (`POST /v1/organizations/plugins`) returns. The example response gives it three keys, `assessment`, `reason` and `status`:

```json
"content_scan": {
  "assessment": "warn",
  "reason": "credential_exposure",
  "status": "completed"
}
```

`status` is `processing` while a scan runs, `completed` when it ran to completion, and `errored` when it could not run or its outcome cannot be read. The Plugins API is for Claude Enterprise organizations only, not Claude Platform (Claude Console) organizations or those with HIPAA readiness enabled.